A Java team lead keeps postponing three chores: replacing an older style of value class, taking a framework upgrade that breaks things, and changing settings that depend on how each project is laid out. She wonders whether an agent has handled work like this anywhere in practice.

Anthropic's case study on Spotify lists those same kinds of work. Spotify's background coding agent, built on the Claude Agent SDK, handles complex migrations that were previously hard to automate. The examples given are converting Java AutoValue classes to Records, managing framework upgrades with breaking changes, and making configuration updates that require codebase awareness.

Spotify's earlier automation relied on deterministic scripts using abstract syntax tree (AST) manipulation or regex patterns, which limited most automated changes to simple modifications. With the agent, engineers describe the transformation in plain text and Claude Code executes it.